**Computer use fails even though the beta header is set**

A computer use request to the Claude API can carry the matching beta header and still come back as HTTP 400. The model has to accept the tool version itself, and the header can't make up for a mismatch. Claude Opus 5.5 provides an example: its `invalid_request_error` opens with `'claude-opus-5-5' does not support tool types: computer_20251124.` The message names the model ID first and then the refused tool type, here `computer_20251124`.